Analytics Chat, a feature of Claude's Enterprise plan, lets a user ask Claude questions about their organization's usage in plain language. Anthropic presents it as an alternative to clicking through dashboard tabs or exporting data. The user states what they want to know about how the organization uses Claude, and the answer comes back in the chat.